A pharmacy chain's store-locator assistant is being ported to Claude on Amazon Bedrock's `bedrock-runtime` endpoint, the one behind the `InvokeModel` and `Converse` APIs. The porting checklist has two open items. One request setting let the server handle the backup plan, and another switched on caching for the whole request with a single field.

Neither setting carries over, but each has a replacement. Server-side fallback, controlled by the `fallbacks` parameter, is unsupported on `bedrock-runtime`, so the developer implements the client-side fallback pattern in the application. Automatic prompt caching, turned on with the top-level `cache_control` field, is also unsupported, so the developer places explicit cache breakpoints instead. These two are among several capabilities the endpoint lacks. Others include the Files API, server-side tools, Message Batches and Claude Managed Agents.